**Name matching in the redact and strip settings**

The redact and strip settings of Claude Code's self-hosted Agent Proxy, which keep values out of the checks the proxy sends to Anthropic, match header and query parameter names in any letter case. Spelling is a separate matter for query parameters: list each spelling your tools send in `SELF_HOSTED_AGENT_PROXY_REDACT_QUERY_KEYS`, because a differently spelled name isn't redacted.

```sh
SELF_HOSTED_AGENT_PROXY_REDACT_QUERY_KEYS=api_key,api-key
```